The Within plugin in the Claude marketplace, which connects an AI assistant to a Within workspace, lists nine tools that concern an organization's processes:

- `search_processes`
- `get_process_details`
- `query_process_details`
- `get_process_hierarchy`
- `query_process_hierarchy`
- `get_hierarchy_node_details`
- `get_process_observations`
- `get_observation_citation`
- `get_recent_process_changes`

Process details and the process hierarchy each appear under both a `get_` name and a `query_` name.